Legacy status does not mean that Claude Haiku 4.5 has been switched off. The model is listed as Active (legacy) and is still available to call. It was released on October 15, 2025, and its retirement will come no sooner than October 15, 2026, one year later. That date is a lower bound, not a fixed shutdown day. Developers using it should consider migrating to Claude Haiku 5.5, which is the current Haiku model.